An HR coordinator at a logistics firm has a mixed list for the week: add a new driver, start the month's pay cycle, check a payslip, and follow up on a fuel expense claim. Before adding anything to Claude, he wants to know whether one tool reaches all of those records. According to its listing on Claude's marketplace, the Zoho Payroll MCP connector can create, run, track and manage five kinds of payroll item: pay runs, employees, salary components, payslips and reimbursements. His list maps onto those categories. The new driver is an employee, the monthly cycle is a pay run, and the fuel claim is a reimbursement. The listing describes the connector as letting AI assistants do this payroll work through natural language.